`created_by` on a `plugin_version` object in the Claude Enterprise Plugins API identifies who uploaded that version. One form is an `api_actor` with an `api_key_id`. Its companion field, `release_notes`, holds the text supplied with the upload, which claude.ai shows in its version history. These two fields come in addition to the ones that mirror the plugin's served version.

```json
{
  "release_notes": "Adds the call-prep command.",
  "created_by": { "type": "api_actor", "api_key_id": "apikey_01Nq9vN6rT2zH7uW4bX5mR8s" }
}
```